# Worked example: a camera test that renders nothing

Suppose a developer builds a web page that tests a user's camera with the Zoom Probe SDK, and the video diagnostic shows no picture. She works through the Probe SDK 5-Minute Preflight Runbook from the partner-built Zoom plugin in Anthropic's knowledge-work-plugins repository.

**Surface.** The runbook's first step asks whether the use case is web diagnostics and not the meeting/session join runtime. Her page only runs tests, so it qualifies. Of the three scopes (device checks only, network checks only, full diagnostics), she has chosen full diagnostics. The step also asks which renderer target she uses, `video-tag` or a canvas-based renderer.

**Order.** She compares her code with the runbook's lifecycle: `requestMediaDevicePermission()`, then `requestMediaDevices()`, then `diagnoseAudio(...)` / `diagnoseVideo(...)`, then `startToDiagnose(jsUrl, wasmUrl, config, statsListener)`, and finally `stopToDiagnose*` and `cleanup()` on exit. Her calls match.

**Quick probes.** She runs the four checks:

- The permissions prompt appears and resolves as expected: pass.
- The devices list shows the expected microphone, speaker and camera: pass.
- The video diagnostic renders to the selected target: fail.
- The network diagnostic emits stats and a final report: pass.

**Decision tree.** Had she received no media diagnostics at all, the runbook would point her to denied permissions or an insecure context. Her failure is limited to video, and for failing video diagnostics the runbook names two suspects: a mismatch between renderer and target, or an unsupported renderer type. She returns to the `video-tag` versus canvas choice and checks that her renderer and target agree.